A build engineer pushed an update to the command-line tool bundled with the Claude Agent SDK for Python, then needed to trace each step between his push and the new package. The automatic release runs in a fixed order.

First, the `Test` workflow runs on the push to `main`. When it completes successfully, `auto-release.yml` fires via `workflow_run`. That workflow verifies two things: the trigger commit message, which has the form `chore: bump bundled CLI version to X.Y.Z`, and that `_cli_version.py` changed.

Next it reads the current SDK version from `_version.py` and increments the patch number, for example `0.1.24` → `0.1.25`. Finally it calls `build-and-publish.yml`, which builds, publishes, pushes, tags, and creates a GitHub Release. If no release appeared, the `Test` result, the commit message and the changed file were the conditions to check.